Refusals from Delete project, the Compliance API endpoint that Claude Enterprise organizations call to remove a claude.ai project, arrive as 409 Conflict when sessions are the obstacle. For a project in the new projects experience, a session that blocks the delete triggers this response; the session of a thread connected to the project owner's computer is one such case. Size matters too: a project holding more than 5,000 sessions can be refused with the same 409.